**Charging a customer's own organization for usage**

Nadia runs a small company whose app calls Claude for its business customers. She pays for all usage and rebuilds each customer's share in a spreadsheet, and one customer would rather be billed directly.

The optional `billing_policy` parameter of the beta Messages API declares which organization is billed for a request:

```json
{"billing_policy": {"type": "billing_policy", "bill_to": "user_profile"}}
```

This bills the customer behind the user profile named in the `anthropic-user-profile-id` header instead of Nadia's organization. If that customer has not linked an Anthropic organization to the profile, or has not allowed her organization to bill it, the request is rejected rather than billed to her. Omitting the field or sending `"bill_to": "self"`, the default, bills as usual. Message Batches does not currently support `"bill_to": "user_profile"`, so this option is unavailable for her batch jobs.